**Q: With the Zoom Meeting SDK on Linux, I call `StartRawRecording()` on the line right after `Join()` returns success, correct?**

Not in the flow shown by the Zoom plugin's `meeting-sdk/linux` skill (anthropics/knowledge-work-plugins). There, recording begins inside the `MEETING_STATUS_INMEETING` callback, and the start call comes after two checks. The bot first obtains the recording controller and fails if it is null, then confirms that `CanStartRawRecording()` returns `SDKERR_SUCCESS`. Only then does it call `StartRawRecording()`, and it checks that result too.

```cpp
// In MEETING_STATUS_INMEETING callback:
auto* record_ctrl = meeting_service->GetMeetingRecordingController();
if (!record_ctrl) {
    throw std::runtime_error("recording_controller_unavailable");
}

if (record_ctrl->CanStartRawRecording() != SDKERR_SUCCESS) {
    throw std::runtime_error("raw_recording_not_permitted");
}

SDKError record_err = record_ctrl->StartRawRecording();
if (record_err != SDKERR_SUCCESS) {
    throw std::runtime_error("start_raw_recording_failed");
}
```

Each failure throws its own message, separating a missing controller from denied permission or a failed start.